While looking for an invoicing tool, Tomasz landed on claude.com/marketplace and saw plugins, connectors, partner products and service partners laid out for browsing. He maintains a connector for his own time-tracking app and spent a while hunting for a "list your product" form on that site. He found none.

The site he visited is Claude Marketplace, a website for browsing those offerings. It doesn't take submissions through a process of its own. A developer who arrives there wanting a listing submits to Anthropic's directory instead, the catalog of plugins and connectors that people browse inside Claude at claude.ai/directory. For Tomasz, that means opening the developer portal at claude.ai/directory/manage from a claude.ai account on a paid plan and starting a submission there. Anthropic checks it before listing it.